# How to use next-steps suggestions

The next-steps plugin, found in the anthropics/claude-plugins-community repository on GitHub, proposes what to type next. When a turn ends, it lists up to three candidate prompts above the input box:

```
next:
  1: run the tests you just wrote
  2: do the same for the settings page
  3: /code-review high
  0: dismiss
```

**Step 1: Read the list.** Each numbered line is a prompt that could follow the turn that just finished. There are never more than three.

**Step 2: Pick a suggestion.** With the prompt box empty, press `1`, `2` or `3`. Clicking a suggestion works as well. Either way, the chosen text is written into the box as a draft.

**Step 3: Or take the top one with Tab.** The first suggestion also appears inside the box as ghost text, meaning dim placeholder text. Pressing Tab accepts it. In the list above, Tab would take "run the tests you just wrote".

**Step 4: Edit the draft.** The text is now in the box and can be changed. After choosing "do the same for the settings page", for instance, you could add a detail before sending it.

**Step 5: Press Enter.** Sending is always your action. The next-steps plugin never submits a prompt on its own, so a draft is not sent until you press Enter.

If none of the suggestions is useful, press `0` to dismiss them and type your own prompt.